# How connector sign-in works in the Claude Office add-ins

Claude for M365 (the add-ins for Excel, PowerPoint, Word, and Outlook) can run on a third-party platform: Amazon Bedrock, Google Cloud Vertex AI, Microsoft Foundry, or an LLM gateway. In that deployment, a connector is a remote MCP server that IT lists in the `mcp_servers` configuration key or in the Enterprise Admin Console. Some connectors show a "Connect" button. For each of them, wherever it was listed, the add-in runs one flow from the browser: the OAuth 2.0 authorization-code grant with PKCE.

The flow begins with discovery, because the add-in has to learn which authorization server handles sign-in. An MCP server can tell it in two ways. It can publish OAuth protected-resource metadata (RFC 9728) that names the authorization server, or it can serve authorization-server metadata (RFC 8414) at `/.well-known/oauth-authorization-server` on its own origin.

Registration comes next. The metadata has to include a `registration_endpoint` that accepts dynamic client registration (RFC 7591) for a public client, meaning one with no secret. This requirement is called open registration. An administrator can't replace it with a client ID registered in advance, since `mcp_servers` has no field for one. A server in `mcp_servers` that lacks open registration gets a static credential in the entry's `headers` instead:

```json
{
  "url": "https://tools.example.com/mcp",
  "label": "Internal tools",
  "headers": { "X-Api-Key": "sk-tools-xxxxx" }
}
```

After the user signs in, the authorization server sends the browser to the add-in's redirect URI. That address is `https://pivot.claude.ai/auth/gateway-callback`, and the authorization server must accept it.